**Q: We use Microsoft Purview. If Anthropic's Compliance API shows a sensitivity label on a file that someone uploaded to a Claude chat, can I take that as the file's verified classification?**

No. Use it as a signal to alert on. In the response of the Compliance API's Get chat messages endpoint (`GET /v1/compliance/apps/chats/{claude_chat_id}/messages`), each message's `files` list holds the user's uploads, and each upload has a `purview_sensitivity_labels` field. That field reports the Microsoft Purview sensitivity labels that the file had at the time it was uploaded. Its value is one of Found, NotApplicable, Unreadable or NotChecked, or it is null when no answer is available.

The values come from unsigned text inside the file itself, which is why they are not proof of how the file is classified.